**Q: In Zoom's React SDK, does the hook that lists screen sharers return full participant objects, the way `useSessionUsers()` does?**

It doesn't. `useScreenShareUsers()` in `@zoom/videosdk-react` returns the users currently sharing their screen as user IDs. Each ID goes to a `ScreenSharePlayerComponent`, which renders the screen share stream, through its `userId` prop. These players belong inside `ScreenShareContainerComponent`, which the Zoom plugin's React Hooks reference marks as the required container for screen share players.

```tsx
const screenshareusers = useScreenShareUsers();

<ScreenShareContainerComponent>
  {screenshareusers.map(userId => (
    <ScreenSharePlayerComponent key={userId} userId={userId} />
  ))}
</ScreenShareContainerComponent>
```

Since each array item is already an ID, the same value serves as both the React `key` and the `userId` prop.